**Q: Our legal team hasn't hooked up any library of past board consents. Will the `/written-consent` skill in the corporate-legal plugin still draft something useful?**

It can, provided seed consents (sample consents that show your company's format) are available. In Anthropic's claude-for-legal repository, the skill tells Claude that when no consents repository is connected, it should extract the format from the seed consents in `~/.claude/plugins/config/claude-for-legal/corporate-legal/CLAUDE.md`. Claude is also told to flag the limit: no precedent search is available, so the draft follows house format without substantive precedent matching. It then suggests checking whether you have a prior consent for that action type to use as a substantive starting point. If there is neither a repository nor a seed document, the skill has Claude stop before drafting.